**`BetaMCPToolUseBlock` and `BetaMCPToolResultBlock` (Anthropic Go SDK)**

These two block types appear in `response.Content` when a Claude API request uses the beta MCP Connector. `anthropic.BetaMCPToolUseBlock` carries the call, with `ServerName`, `Name` and `Input`. `anthropic.BetaMCPToolResultBlock` carries the result, with `IsError` and raw content available through `b.JSON.Content.Raw()`. A type switch on `block.AsAny()` separates them.

```go
for _, block := range response.Content {
    switch b := block.AsAny().(type) {
    case anthropic.BetaMCPToolUseBlock:
        fmt.Println("call:", b.ServerName, b.Name, b.Input)
    case anthropic.BetaMCPToolResultBlock:
        fmt.Println("result:", b.IsError, b.JSON.Content.Raw())
    }
}
```